Hannah manages customer support for a scheduling tool and was asked to summarize a month of tickets. Half the writers complain that the product sends too many notifications, and others complain that it sends too few. She is tempted to drop the topic because it muddies her summary.

According to the synthesize-research skill in Anthropic's product-management plugin, she should keep it. The skill tells Claude that contradictions in the data "are interesting, not inconvenient," because they often reveal distinct user segments, that is, groups of users with different behaviors, goals or contexts. Its workflow has Claude note contradictions while grouping observations into themes and record context for each source, such as user segment, use case and experience level. Sorting Hannah's tickets by that context could show two groups with opposite needs, though the skill says "often," so the split has to be checked in the data.